**Q: I'm pretty new to MCP. I sent a request and got back a normal result, no error, but it says `"resultType": "input_required"`. Did it work or not, and what am I supposed to do?**

The request isn't finished yet. In Model Context Protocol (MCP) version 2026-07-28, each result has a `resultType` that tells the client how to parse it, and `"input_required"` means that the request requires additional input.

In that case the result contains an `InputRequiredResult` object, which holds instructions for the client to provide the additional input. Your client follows those instructions and then retries the original request. Don't parse this response as the final answer: the value that signals a successfully completed request with final content is `"complete"`. Checking `resultType` first, before reading anything else in the result, lets your client choose between the two paths.